**What is Resumable Messages for, in relation to thinking?**

*A colleague dropped the name Resumable Messages when my proof-checking request came back with nothing but a thinking block. How does it relate?*

It covers the case where thinking uses up the whole output limit. On the Claude API, thinking and text share `max_tokens`, and a hard request can spend all of it on reasoning before any answer appears. Resumable Messages lets Claude continue that same reasoning in another request.

Confirm first that this is what happened: the response has a `stop_reason` of `max_tokens`, which means the limit was reached. For future requests of this kind, raise `max_tokens` when the reasoning is needed, or lower effort when it isn't.